A window of 300 milliseconds is what a local Model Context Protocol (MCP) server has to exit when Claude Code disconnects it on Windows. The notice arrives as a closed stdin, so a server that saves state or clears lock files should treat that as its cue and finish in time. A process that outlasts the window has its process tree ended. That pair of steps is how Claude Code stops a stdio server on Windows.